**Four mistaken beliefs about trimming Claude API input cost**

*"Cutting input means withholding information from the model."* The Claude API approach is progressive disclosure. The model receives what the task requires up front and is given a way to fetch the rest, for example a tool that returns sections of a reference document on demand.

*"Every disclosure technique should be switched on."* Each one has a skip-when condition. Tool search with `defer_loading` on rarely used tools loads definitions only when needed, but it pays once schemas pass roughly 10K tokens, and below that the search step is overhead. Mounting a large table through the Files API and computing on it with code execution keeps the table out of context, yet it should be skipped when there is nothing to extract or compute, since the sandbox round trip only adds tokens.

*"Testing the cache costs nothing."* A cache probe, the scratch script that sends one representative request twice with identical bytes to check prompt caching, makes two real Claude API calls. They consume real tokens, so the probe runs only with approval. It may execute the project's tools as well, which calls for a scratch environment when those tools mutate state.

*"Any cache activity in the probe's output counts as a pass."* The probe's verdict rests on `cache_read_input_tokens` for the second request. When that value is zero, the script exits non-zero, whatever `cache_creation_input_tokens` shows.